A law student starting a new term wants to know whether Claude can work with the courses and readings in her study library, or add new ones. The Kuliko AI plugin in the Claude marketplace connects a Kuliko study library to Claude and lists the tools, or named operations, that it provides. Two concern subjects: `create_subject` and `list_subjects`. Four concern documents: `create_text_document`, `get_document`, `get_document_text` and `list_documents`. Going by the names, both groups cover creating items and listing them, and the document group also covers retrieving a document or its text. These six tools match Kuliko's statement that a learner can organize every subject in one study library, where documents serve as input for flashcards, quizzes, summaries and mind maps.